# Migration checklist: from Claude Haiku 4.5 to Claude Haiku 5.5

Swapping the model ID is not enough when a Claude Messages API request uses thinking, the reasoning Claude can do before it answers. These two Haiku versions configure it differently.

**1. Recognize the old setup.** Claude Haiku 4.5 (`claude-haiku-4-5-20251001`) thinks only when the request sets `thinking`, and manual extended thinking is the only kind it supports. Claude Opus 4.5 (`claude-opus-4-5-20251101`, deprecated on Anthropic-operated platforms) and Claude Sonnet 4.5 (retired, except on Amazon Bedrock `bedrock-runtime`) work the same way. An existing request might contain:

```json
{
  "model": "claude-haiku-4-5-20251001",
  "max_tokens": 16000,
  "thinking": {"type": "enabled", "budget_tokens": 8000}
}
```

In this legacy mechanism, `budget_tokens` is a target and not a strict cap. It covers the full thinking, not the summary that comes back, and it stays below `max_tokens` unless interleaved thinking is used.

**2. Remove the budget.** Claude 4.7 and later models reject `type: enabled` with `budget_tokens` and return a 400 error. Adaptive thinking (`type: adaptive`), where Claude chooses when and how much to think, replaces it.

**3. Set depth with effort.** The `effort` parameter goes inside `output_config`. Its levels rise through `low`, `medium`, `high`, `xhigh` and `max`, and only some models support the last two.

```json
{
  "model": "claude-haiku-5-5",
  "max_tokens": 16000,
  "thinking": {"type": "adaptive"},
  "output_config": {"effort": "medium"}
}
```

**4. Revisit requests that never set `thinking`.** Those ran without thinking on Claude Haiku 4.5. On Claude Haiku 5.5 (`claude-haiku-5-5`), omitting the parameter gives adaptive thinking. To keep thinking off, send `thinking: {"type": "disabled"}` at `high` effort or below. Claude Opus 5 (`claude-opus-5`) has the same default and the same effort condition. Claude Sonnet 5 (`claude-sonnet-5`) also thinks by default, and `disabled` turns that off.